**Automating the code half of end-customer attribution**

Attributing Claude requests to end customers on a cloud platform can involve two kinds of work: editing code so every ID lands where the platform expects it, and linking accounts, projects or organizations. Only the first can be handed to Claude Code; the linking stays with the developer. The code changes come from this subcommand, which adds user profiles to the codebase:

```
/claude-api user-profiles
```